**The Campaigns tag of the Zoom Contact Center API**

Campaigns is the tag that groups outbound campaign endpoints in the Zoom Contact Center API. According to the reference in the partner-built Zoom plugin (anthropics/knowledge-work-plugins), it holds 21 operations, and every path begins with `/contact_center/outbound_campaign/`. Three path segments follow that prefix: `campaigns` for the outbound campaigns themselves, `contact_lists` for campaign contact lists and the contacts inside them, and `dnc_lists` for the phone numbers on a campaign DNC list.

```
/contact_center/outbound_campaign/campaigns
/contact_center/outbound_campaign/contact_lists
/contact_center/outbound_campaign/dnc_lists/{dncListId}/phones
```